A tools programmer is curious about one thing before she installs anything. With hundreds of editor tools on offer, how does Claude find the right one and learn what inputs it takes?

The Unreal Engine Skills plugin for Claude Code handles this with a three-step workflow called discover-and-dispatch. A toolset is a group of tools, and the plugin exposes 30+ of them via Unreal's ToolsetRegistry. The steps run in this order:

1. It lists the available toolsets.
2. It describes their schemas.
3. It invokes tools with validated arguments.

The first two steps are the discovery, and the third is the dispatch. When she asks Claude to add a Niagara emitter to an actor, the tool call comes after the toolsets have been listed and their schemas described, and its arguments are validated.